**Building the usage report address for a Google Cloud project**

An organization that requests its Messages API usage through Google Cloud (Anthropic managed) calls `claude.googleapis.com` in place of `api.anthropic.com`. The address names the project and the `global` location, continues with `claudeOrganization/invoke`, and finishes with the Claude API path:

```
https://claude.googleapis.com/v1/projects/$ANTHROPIC_GOOGLE_CLOUD_PROJECT/locations/global/claudeOrganization/invoke/v1/organizations/usage_report/messages
```

A `GET` request to this URL reaches the Get Messages Usage Report endpoint. Keep in mind that it is legacy: the Usage and Cost Analytics API endpoint `GET /v1/organizations/analytics/usage` is the recommended one for new integrations.